`inferenceFoundryResource`, `inferenceFoundryBaseUrl`, `inferenceFoundryTenantId` and `inferenceFoundryClientId` are Microsoft Foundry keys in Claude Desktop on 3P that are labeled "Consent required". A value that a bootstrap server delivers for any of them applies only after the user approves it, unless machine-scoped device management set that server's address. The `trustBootstrapDelivery` key overrides this default. Values set in an MDM profile, the local configuration file or the Enterprise Admin Console need no approval.